"Summarize our gaps ahead of the audit" and "What's my SOC 2 completion status?" are plain-language requests that a user can put to Claude about their compliance work. So are "Show all my most important failing tests" and "Draft a PR to fix my infrastructure misconfigurations within this repo", where a PR is a pull request. These four are the sample prompts in the marketplace listing for the Vanta plugin, and they show how it is used once installed.